**Giving members the organization's own version of a tenant connector or plugin (Claude for Government)**

Suppose an organization owner in Claude for Government wants members to get the organization's own connector in place of one the tenant supplied. The tenant's item cannot be edited from the organization-level Config page, but the owner can add a connector and give it an identical name. For that organization's members, the newly added one then outranks the entry marked **Inherited from your tenant**. Plugins follow the same name-matching rule.